A construction firm's admin tool removes workspaces for finished jobs. A removal fails with "The delete was not run, and nothing was deleted.", and the tool shows the workspace as fully intact. That display may be wrong.

The Claude Compliance API returns this 503 with type `overloaded_error` and `error.details.error_code` set to `deletion_not_run` when either of these calls could not run:

```text
DELETE /v1/compliance/apps/projects/{project_id}
DELETE /v1/compliance/apps/chats/files/{claude_file_id}
```

The first applies to a project in the new projects experience, and the second to one of that project's files. "Nothing was deleted" describes only the request that received the error. A previous request for the same project might already have removed some of its sessions, or the project itself. The tool should identify the error by its code and check the project's state before reporting it as untouched.